One internal signing authority covers the staging sites, dashboards, and build servers of a board game publisher. Reusing it for the proxy that lets claude.ai reach the rules database looks like a time saver.

An MCP tunnel in Claude Enterprise calls for a separate one. With the **Your own server certificate** option, the tunnel trusts the certificate authority (CA) that you add with an Owner, and your proxy presents a certificate issued from it. The risk comes from combining two things: a connect token, which an install stores in its `tunnel-connect` Secret, and a certificate for your tunnel domain. Anyone who holds a connect token and can obtain such a certificate from your CA can impersonate your proxy. Dedicate the CA to the tunnel, so create a self-signed root CA for this purpose and leave the shared one for its other work.